"If the API caches our tool schema, does it keep the chat too?" asks a new engineer on a used-bicycle marketplace. The team's Claude assistant turns a seller's rambling description into a `create_listing` call, and the price must arrive as a number.

The team gets correctly typed arguments from strict tool use, which means setting `strict: true` on the tool definition in a Claude API Messages request. The feature treats schemas and conversations differently. Tool schemas are cached temporarily, for up to 24 hours since last use. Prompts and responses, such as the seller's description and Claude's reply, are not retained beyond the API response.

Exceptions exist. Retention can occur when the model in use has its own data retention requirements, and where it is needed to comply with law or to combat misuse. The engineer should check the requirements of whichever model the team chooses.